**Q: New to Claude Cowork here. How do I get something done for me every week without asking each time?**

Describe the outcome you want repeated, and Claude sets up the schedule and turns it into a recurring task. Anthropic's guide to Claude Fable 5 in Claude Cowork calls this "delegating the timing" and gives this example prompt: "I want to start every Monday knowing what changed in the pipeline and what needs a decision."

Claude can also save a procedure as a skill, which teaches it how your team does a piece of work, and put that skill on a schedule, working through the tools you have already connected. Scheduled tasks count toward your usage limit, so turn off any you stop needing.